**Decision guide: what to do after a successful metrics pull in Claude in Chrome**

Claude in Chrome, the browser extension available on all paid plans, has just compiled a summary from your analytics dashboards. The next move depends on what you need.

| Your need | What to use |
|---|---|
| The summary lacks data from another tool | A follow-up prompt naming that tool |
| The team should see the results now | A follow-up prompt to reformat and post to Slack |
| You will repeat the pull | A shortcut |
| The pull should happen at a set time | A schedule |

**More data.** Keep the conversation going rather than beginning again. Claude can look in a new tab and add to the summary it already built, for example MRR, new subscriptions and churn rate from Stripe.

**Sharing.** Once the summary is ready, ask Claude to reshape it, perhaps as a few bullet points of highlights, and to post it straight to a team channel such as #product-weekly in Slack.

**Repeating.** A shortcut is a saved workflow. Click the shortcut icon below the prompt that worked. To run it by hand later, type "/" and select it. A shortcut can also be given a schedule for when it should run next.

**Fixed timing.** Click the clock icon in the extension panel to schedule the workflow. A Monday morning run suits a team whose weekly product sync needs the metrics summary ready beforehand.